"Connector failed to authorize" is an error that can appear when a user adds QuickDesign's remote MCP (Model Context Protocol) server to claude.ai as a custom connector. QuickDesign's skill documentation lists two likely causes in its MCP troubleshooting table: the browser blocked the authorization popup, or it blocked third-party cookies. The suggested fix is to allow popups for claude.ai and to try the connection again in an Incognito window.